No API key has to be entered in chat when a user links Claude to this video service, because signing in happens through the browser. Processing of videos is drawn from the credits that the user holds with the service. Both points come from the Claude marketplace listing for the VideoDB connector.